**We buy most of our infrastructure through cloud providers. Can we run Claude Managed Agents on a partner-operated cloud, and do Anthropic's session prices carry over?**

Among partner-operated cloud platforms, Amazon Bedrock is the only one that offers Claude Managed Agents. It isn't available on the others.

Anthropic's prices don't carry over to Bedrock. There, AWS bills the sessions, and Anthropic's Claude Managed Agents rates, including the $0.08 USD per session-hour runtime rate, don't apply. Take care not to confuse Amazon Bedrock with Claude Platform on AWS, where session token and runtime charges convert to Claude Consumption Units at the standard rate.